Ines edits a technology newsletter for schoolteachers, and her draft on Anthropic's model lineup has a gap. She wants to say where one recently announced model sits among the others, and whether any earlier release shares its version number.

The model is Claude Opus 5.5, and Anthropic's changelog describes it as the first model in the Claude 5.5 family. Nothing in that family came before it. The models Anthropic compares it with carry different numbers: Claude Fable 5.1 is the reference for performance on most work, and Claude Opus 5 is the reference for cost and output speed. Ines can therefore write that the Claude 5.5 family began with an Opus model, Claude Opus 5.5, and treat Fable 5.1 and Opus 5 only as comparison points.